A developer at a recruiting platform must choose among three Claude models for an agent that drafts job postings. His spreadsheet ranks them by tokens per second and by how quickly the first token shows up, and he is about to pick the top row.

Those columns describe the model's speed, while recruiters wait for a finished posting. A model with fast output can write several times as many tokens or take more calls, and a more capable one sometimes finishes in fewer turns.

Candidate models on the Claude API should be compared in seconds per completed task, measured on the eval, meaning his scored set of representative drafting jobs. Output tokens per task go beside those figures, which makes it visible when a quick model is losing its advantage by writing more. His revised table needs a row per model with seconds per completed posting and output tokens per posting.